**Catching `httpx.HTTPError` in a tool**

`httpx.HTTPError` is the exception that the Claude Agent SDK workshop (`anthropics/agent-sdk-workshop`, Python) catches in a tool backed by an HTTP API. The `try` block holds both the awaited request on an `httpx.AsyncClient` named `client` and the `resp.raise_for_status()` check. The `except` branch returns the error as text through the workshop helper `_text_result`, so the agent receives a message instead of crashing on an uncaught exception.

```python
try:
    resp = await client.get(...)
    resp.raise_for_status()
except httpx.HTTPError as e:
    return _text_result(f"Search failed: {e}. Try a different query.")
```